**Q: Backstory for Claude just reads back whatever reps typed into the CRM, yes?**

No, at least not by the plugin's own description. Backstory's listing in the Claude marketplace says: "Get answers based on what actually happened, not just what got logged in your CRM." CRM records are part of what the plugin connects Claude to, but the listing names emails, meetings, and calls alongside them as parts of a team's deal and account history. The statement about answers reflecting what actually happened is the listing's claim about the product.